A beekeeping app has a fast model answer hive questions while a stronger model supplies a plan partway through. Its developer tries to tell good advice from failures by the name of each response block, yet the name never changes.

That is how the Claude API advisor tool (beta, `advisor-tool-2026-03-01`) works. Whichever advisor model is consulted, the block type is `advisor_tool_result`. The variation lies in the block's `content`, a discriminated union with three members: `advisor_result` (`text`, `stop_reason`), `advisor_redacted_result` (`encrypted_content`, `stop_reason`) and `advisor_tool_result_error` (`error_code`). In the Python SDK, the branch belongs one level down:

```python
for block in response.content:
    if block.type == "advisor_tool_result":
        c = block.content
        if c.type == "advisor_result":
            print(c.text, c.stop_reason)
        elif c.type == "advisor_redacted_result":
            print("encrypted advice", c.stop_reason)
        elif c.type == "advisor_tool_result_error":
            print("failed:", c.error_code)
```